**Cache diagnostics finds nothing, my diff finds nothing, and the only thing we changed was enabling thinking. Can that alone break Claude's cache?**

Yes, on models that strip thinking blocks from prior turns. With thinking enabled on such a model, the prompt cache is invalidated on the server side, not by anything in your request body. A payload diff only compares what you sent, so it has nothing to point at, and cache diagnostics, the Claude API's opt-in server-side comparison, can't localize this cause either.

The visible symptom is in `usage`: `cache_creation_input_tokens` lands near the full conversation size on every request instead of covering only the last turn. This depends on the model, so check whether yours strips prior-turn thinking blocks before hunting for a bug in your prompt-assembly code.